**Q: When I bump Claude Code Action to v1.0, I think the `uses:` reference changes but my API key line can stay as it is. True?**

True, going by the examples in the Claude Code Action migration guide. They change the workflow step from `uses: anthropics/claude-code-action@beta`, the v0.x reference, to `uses: anthropics/claude-code-action@v1` for v1.0. The `anthropic_api_key` input is the same before and after, still reading from the `ANTHROPIC_API_KEY` secret:

```yaml
- uses: anthropics/claude-code-action@v1
  with:
    anthropic_api_key: ${{ secrets.ANTHROPIC_API_KEY }}
```

Other v0.x inputs in the same step may still need work, because `mode`, `direct_prompt` and `allowed_tools`, among others, are deprecated in v1.0.